# Comparing Two Spreadsheet Workflows in Claude

Claude's file creation feature builds native spreadsheets with live formulas, meaning that values recalculate when inputs change. Two workflows end in such a workbook but draw their data from different places.

| | Research-driven model | Consolidated workbook |
|---|---|---|
| Where the data comes from | Real market data that Claude looks up online | Files of different types that you already have |
| Example inputs | Rental rates, occupancy trends, local regulations | Meeting notes in a text file, a tracker in a CSV |
| Output | A multi-sheet model using those numbers | A multi-sheet Excel workbook with formulas and formatting |
| After a change | Formulas update automatically for any input | Dependent calculations update |

The research-driven route fits a question whose facts lie outside your files, since it returns research and analysis together. Consolidation fits information that you hold but that is scattered. Its output remains fully editable in Excel, new data inherits the formatting rules, and you can extend the analysis with your own additions.

## How these relate to the broader time savings

File creation saves time on five kinds of work. Three apply directly to spreadsheets like these: combining data from PDFs, websites and spreadsheets; handling repetitive calculations or formulas; and standardizing inconsistent information by cleaning formats, merging duplicate entries and normalizing naming conventions. The other two are transforming content between formats, such as a PDF into a spreadsheet or a text document into slides, and creating multiple related documents with consistent data.